Chats with Claude start out private, and that is always the default. To let someone else read a conversation, the user creates a snapshot of it, meaning a captured copy of the chat, and passes along a direct link to that snapshot. Sharing is therefore a deliberate action that the user takes on a particular chat. Claude does not expose a conversation to other people on its own.